**Q: I'm planning my first big company event and a colleague told me to look at the RSVPify connector for Claude. What kinds of jobs can it actually do for me?**

The RSVPify connector links Claude to RSVPify, an event operations platform. Its Claude marketplace listing names six kinds of work:

- building event websites
- creating registration forms
- managing guests
- seating guests
- sending campaigns
- generating reports

All six can be done without leaving the conversation with Claude. You describe what you want in the chat, such as a new event page or a wrap-up report, and the connector lets Claude carry out that work in RSVPify.